**Stopping charges from pull request agents**

An admin who wants to end spending on GitHub pull request agents might disable usage credits at **Organization settings > Usage** (https://claude.ai/admin-settings/usage). That step leaves the charges in place, since an active agent goes on working and billing. The way to end the spending is to shut off the Claude Ship agents themselves: Claude Approvals first, then PR Steward, then Code Review.